The identity provider in Claude Platform OAuth (beta) is a service in your own infrastructure, and it is never Anthropic. It does two things: it signs short-lived JWTs for your back end, and it publishes its public keys as a JSON Web Key Set (JWKS). The client assertion, the JWT that authenticates your OAuth app to `auth.claude.com`, is issued and signed by this service.